**I've got a dozen external calls some weeks. Is every one researched to the same depth in the Common Room weekly brief?**

No, depth depends on priority. The `weekly-prep-brief` skill in the Common Room plugin directs Claude to research high-priority accounts at full depth. It describes high-priority accounts as those that are large, have an open opportunity, or carry renewal risk. Meetings that are lower priority, or simply short, get 3–4 bullets each instead. A brief check-in with a lower-priority account would be summarized in a few bullets, while a call with an account at renewal risk would receive the full treatment.